An engineer who has finished configuring Okta still needs Anthropic to have a federation issuer, a service account and a federation rule before the workload can call the Claude API through Workload Identity Federation. A Claude Console wizard builds all three. To launch it, the engineer opens `platform.claude.com/keys/workload-identity` (the Workload identity page), clicks **Connect workload**, and then picks the entry used for Okta, which is **Custom OIDC**.